After searching through the server's configuration, an engineer at a car-rental firm still can't find a switch that stops customers' linked pictures from being fetched. The firm's damage-report agent runs on self-hosted Claude Managed Agents.

The switch lives in the Claude Console. An organization admin can turn off images and PDFs by URL there. The choice of organization matters: make the change in the organization that the server's Developer API key belongs to.

Check who else shares that organization first. The setting applies to every application in it, so the firm's other products that send images or PDFs by URL are affected along with the server. The server's own web and MCP settings don't cover these URLs, and turning web tools off doesn't stop the Claude API from loading them.